`workos-widgets` is a skill included in the WorkOS plugin in the Claude marketplace. Its description says to use it when the user is implementing, embedding, or debugging a WorkOS Widget. Four widgets are named specifically: User Management, User Profile, Admin Portal SSO Connection, and Admin Portal Domain Verification.